**A persistent "couldn't be loaded" message**

If "This attestation may have a comment that couldn't be loaded." stays on the Security posture page in claude.ai after a reload, contact your Anthropic account team. The warning against clearing still holds: clearing deletes any comment irreversibly and might not end the message. To help separate the two causes, a load failure for you alone or a stored comment that cannot load, ask another member who can attest whether they get the message too.